# Feature proposal: show recent usage jumps beside pending limit requests

**Background.** Our Claude Enterprise organization has a scheduled job that reviews members' requests for a higher spend limit through the Spend Limits API. It begins with this Python SDK call:

```python
increase_requests = client.beta.organization.spend_limits.increase_requests.list(
    status=["pending"], limit=100
)
```

Every pending request names the requester in `actor.user_id` and has a live `spend_summary` holding the current effective `amount` and `period_to_date_spend`. That is sufficient for a decision without further lookups, and the job will go on working that way.

**Proposal.** As optional context, mark requesters whose spend has climbed sharply from one week to the next. The data comes from the cost endpoint of the Usage and Cost Analytics API:

```python
cost_rows = client.beta.organization.analytics.cost.list(
    starting_at="2026-06-09T00:00:00Z",
    ending_at="2026-06-23T00:00:00Z",
    time_bucket_width="1d",
    actor_types=["user_actor"],
    group_by=["actor"],
    limit=1000,
)

for cost_row in cost_rows:
    actor = cost_row.group.actor
    if actor is not None and actor.type == "user_actor":
        print(f"{actor.user_id} {cost_row.starting_at}: {cost_row.cost.amount}")
```

**Method.** Collect the trailing 2 weeks of rows under `group.actor.user_id`, reading a row only when its actor is present and of type `"user_actor"`. Total the newest 7 days and the 7 before them. A member gets the mark when the newer total exceeds the older by a multiple we pick, such as three. Match marked members to requests by user ID, and display `group.actor.email_address` so reviewers recognize the person.

**Known limitation.** Cost figures for recent days are still subject to change, and the window's last day might be incomplete. Shifting `starting_at` and `ending_at` back by 1 day each removes that day from the comparison.